**Finding and freeing context space in Claude Code**

Messages are not the only thing that fills the context window in Claude Code. Tool definitions from MCP servers, memory files and the system prompt take room as well. An unused MCP server stops contributing its definitions once you run `/mcp disable <name>`. An oversized `CLAUDE.md` memory file can be shortened, or its instructions can be relocated to path-scoped rules so that they load only when they are relevant. To learn how the space divides among messages, memory files, tools and system prompt before changing anything, run `/context`.